The chief financial officer of a family-owned manufacturer has hired bankers to run a sale, and she asks what material to pull together for the first anonymous summary that buyers will see.

The teaser skill in Anthropic's Investment Banking plugin (GitHub repository anthropics/financial-services) begins by gathering seven inputs for a teaser, the anonymous one-page profile used in sell-side M&A. It needs a company description that covers what the business does and how it makes money, and the sector or industry. It needs key financial metrics: revenue, EBITDA, growth rate and margins. It also asks for the geographic footprint and for three to five key selling points. The last two inputs are decisions: what to anonymize versus what to disclose, and whether the target buyer audience is strategic, financial, or both.